# Onboarding Sheet: Names to Get Right in a Self-Hosted Managed Agents Project

Welcome to the team. Our stack uses Claude Managed Agents (beta) with a self-hosted environment, and the codebase mixes Python, TypeScript and Go. Three sets of names trip up most newcomers.

**The worker class.** The self-hosted worker is a class called `EnvironmentWorker` in every language. Only its location changes:

| Language | Import from |
| --- | --- |
| Python | `anthropic.lib.environments` |
| TypeScript | `@anthropic-ai/sdk/helpers/beta/environments` |
| Go | `anthropic-sdk-go/v2/lib/environments` |

```python
from anthropic.lib.environments import EnvironmentWorker
```

Some of our files call `client.beta.environments.work.worker(...)` instead of importing the class. That call is a factory, and it hands back the same `EnvironmentWorker`, so the two styles aren't competing implementations. The factory sits next to three other client methods: `environments.work.poller`, `environments.work.stats` and `environments.work.stop`.

**Attaching a resource to a session.** The verb is `add`. In Python and TypeScript, write `client.beta.sessions.resources.add`; in Go, write `client.Beta.Sessions.Resources.Add`. Muscle memory suggests `create`, because agents, environments and sessions all use it, but session resources don't.

**Reading the event stream.** A session's events can be streamed. Python and TypeScript do so through `client.beta.sessions.events.stream`. In Go, typing `Stream` won't find the method, because it is named `StreamEvents`:

```go
client.Beta.Sessions.Events.StreamEvents
```

Session threads follow the same Go naming, with `client.Beta.Sessions.Threads.Events.StreamEvents`.